**Version 23.04 and version 11: two minimums for nf-core runs**

A Nextflow release older than 23.04 needs updating, which `nextflow self-update` does. A machine with no Nextflow at all gets it this way:

```bash
curl -s https://get.nextflow.io | bash && mv nextflow ~/bin/
```

Java has its own floor of version 11. An older Java, or none, is fixed with:

```bash
sudo apt install openjdk-11-jdk
```

Both minimums and their fixes belong to the Step 1 environment check of the `nextflow-development` skill, which Anthropic publishes in its Bio-Research plugin.